**Starting model versus enforced model in Claude Code**

An admin who starts everyone on a particular model may see users leave it by running `/model` and choosing Default, which puts them on the runtime default. This is expected, because the key that picks the starting model, `model`, only governs session start. To constrain Default in Claude Code, `enforceAvailableModels` or one of the keys that block specific versions (`deniedModels`, `availableModelsMatch`) has to apply to it. Absent those, the value in `model` has no bearing on what Default resolves to.